# Worked example: a build server in the Claude Desktop environment picker on Linux

An administrator delivers Claude Desktop's configuration to Linux devices and wants every developer to see the team's build machine as a ready-made SSH connection for Code sessions. The keys go in `/etc/claude-desktop/managed-settings.json`, alongside the other settings:

```json
{
  "sshHostAllowlist": ["*.dev.example.com"],
  "sshConfigs": [
    {
      "id": "build01",
      "name": "Build server",
      "sshHost": "build01.dev.example.com"
    }
  ]
}
```

The two keys do separate jobs. `sshHostAllowlist` allows one domain, and `sshConfigs` adds one named connection. On its own, `sshConfigs` doesn't turn SSH remote sessions on. If the connection's resolved hostname matched no allowlist entry, **Build server** would still be listed, but Claude Desktop would refuse to connect to it.

To check the result, a developer quits Claude Desktop, reopens it and looks at the environment picker. **Build server** is under **Other machines**, or under **SSH** on a release before Claude Desktop 19.28495.1.

Later the team asks for sessions to begin in a projects folder. On Claude Desktop 20.12914.0 or later, the administrator adds `startDirectory` to the entry:

```json
{
  "id": "build01",
  "name": "Build server",
  "sshHost": "build01.dev.example.com",
  "startDirectory": "~/projects"
}
```

The value names a folder on the host, not on the developer's device, and it has to begin with `/` or `~/`. New sessions start in that folder, and each developer still confirms that they trust it.